The Analytics API key is the credential that the Claude Enterprise Analytics API uses. Technically it is an Enterprise Admin API key that is created in claude.ai and carries the `read:analytics` scope. It is a different key type from the Console Admin API key, which begins with `sk-ant-admin01-...` and is created in the Claude Console. A Console Admin API key has no ability to call the Claude Enterprise Analytics API.